**Q: Doesn't `/code-review` in Claude Code always fan out into a bunch of subagents? I ran it today and it didn't seem to spawn them.**

Not always, as of Claude Code 2.1.274 (September 17, 2026). That release changed the `/code-review` command to use leaner inline review prompts instead of spawning many review subagents, the separate helper agents it had launched to do the review.

There is a condition attached: the change applied to every model that has no tuned settings of its own. If your session's model is one of those, an inline review without the crowd of subagents is what 2.1.274 was meant to produce. Models that do have their own tuned settings were outside what this change described.